A bike-rental chain's support agent consults a price list that must read the same from the first tool call of a session to the last. The developer has attached the list as non-writable and is drafting a script to restore the files if they change.

Blocking the change is more direct. In Claude Managed Agents (beta) self-hosted sandboxes, a `read_only` memory store is shielded from upload only. The working copy that the Python, TypeScript or Go `EnvironmentWorker` downloads under `/mnt/memory/` can still be altered with `bash`, and later tool calls would read the altered version.

When the agent must not change even its local view, use either control:

- Disable `bash` for the agent.
- Mount the path read-only in your sandbox.

If this agent needs shell commands for other work, the read-only mount is the option that keeps `bash` available.